Default Attack Surface Reduction is stage 1 of the pipeline in the attack-surface-analysis skill, part of Anthropic's Claude Security plugin for Claude Code. Its instructions live in default-attack-surface-reduction.md in the anthropics/claude-plugins-official repository. The stage tells Claude to find code that is reachable in the default configuration but unused by any default functionality, prove the reachability with a code trace, and gate it with zero change to default behavior. Claude is then to write a regression suite that tests the gates and to measure the reduction.